**Our customer is happy to host the bucket but has no interest in managing keys. Dealbreaker?** I'm onboarding them to Enterprise Frontier Safeguards through our Claude-based platform and thought bucket and key came as a pair.

They can skip the key. In Enterprise Frontier Safeguards (EFS), a customer can hold their own bucket in Amazon S3 or Google Cloud Storage, and a key of their own is optional. The key matters when revocation matters: whoever holds a key can revoke it for the traffic that uses it. A customer who needs to be able to revoke their key is one of the reasons to set them up with their own bucket and key. If this customer doesn't need that ability, they can bring the bucket alone.